The address `mcp.windsor.ai` is where the connector in Windsor.ai's paid advertising plugin for Claude connects. That plugin, Windsor.ai for Paid Media, manages and reports on campaigns across ad platforms including LinkedIn Ads, Amazon Ads and ChatGPT Ads. The connector has a shorter name than the plugin does: it is listed as Windsor Paid Media.